Bedrock Mantle became an inference provider option for third-party (3P) deployments in Claude Desktop v1.13576.0, released on 2026-06-16. It reuses two managed configuration keys that already existed, `inferenceBedrockRegion` and `inferenceBedrockBaseUrl`. For authentication, Bedrock Mantle accepts either a bearer token or a credential helper.